**Common questions about becoming fluent with AI**

These answers follow the Claude Academy course "AI Fluency: Framework and Foundations," which teaches the AI Fluency Framework and its four competencies: Delegation, Description, Discernment, and Diligence.

*How quickly can someone become fluent?*
Not overnight. Fluency grows out of intentional practice of the four competencies. The course treats its own completion as only the beginning, and it regards each interaction with AI as a chance to sharpen the skills.

*Do the competencies cover only one style of using AI?*
No. Automation, Augmentation, and Agency are the three major ways of interacting with AI that the framework recognizes, and all four competencies apply in each of them.

*Will the framework go out of date when AI systems improve?*
It is designed to stay relevant as AI systems keep evolving. The four competencies are meant as a lasting framework for guiding work with those systems.

*If AI is this powerful, why does the person's skill matter?*
Powerful does not mean magical. The course warns that an AI system is only as useful and as safe as people make it through thoughtful engagement.

*What attitude toward AI does the course recommend?*
It advises approaching AI as a thinking partner and not merely as a tool. Alongside that stance, the person keeps a commitment to four things: effectiveness, efficiency, ethics, and safety.